Marcus, a sales rep at a firm on a Claude Team plan, told Claude in his personal instructions to "use a casual tone," yet his drafts keep coming back formal. The cause is an organization instruction, a company-wide rule set by an Owner or Primary Owner on a Team or Enterprise plan. His firm's says "Always respond in formal English." When both levels are set and an individual user instruction directly contradicts an organization instruction, the organization instruction takes precedence, so Claude responds formally. Marcus can ask an Owner to change the rule if it doesn't suit sales work. This prioritization relies on prompt-level instructions, so behavior may vary in rare edge cases of direct contradiction. Owners should test their instructions to confirm they produce the expected results.